While setting up PagerDuty for Claude Tag, Fatima, an engineering manager with admin rights, notices a pre-ticked checkbox on the form offering an extra add-on. Her habit is to untick such boxes.

Here she should leave it alone. When the Claude Tag PagerDuty connect form offers to include the PagerDuty plugin, the box should stay selected. The plugin comes from Anthropic's plugin marketplace and is paired with the connector so that Claude knows how to call PagerDuty's API.

A coworker setting up the same connector might not see that offer on the form. In that case the plugin still belongs in the setup, and the admin adds it separately on the **Skills and plugins** tab of the Claude Tag settings.